A postdoc in a marine ecology lab came back from field season in January 2027, opened her laptop, and found she could no longer use the program where she had spent months analyzing sediment data with Claude. She worried the analyses were gone for good.

They weren't. She had been using the standalone Claude Science desktop app, which has closed because Claude Science is now part of Claude. Access to the standalone app ended on December 16, 2026, and on January 8, 2027 for Enterprise organizations. The end of access doesn't delete saved work. To bring her analyses over, she goes to claude.ai/move-claude-science and adds the work to Claude. Her IT team should hold off on wiping the app's folders until she has done so, since a wipe removes the work she could add.